With `MaxTokens` set to 8000 on a request to a Claude model older than 4.6, a thinking budget of 1000 is too small and a budget of 8000 is too large. The minimum is 1024, and the value has to stay strictly below `MaxTokens`. A budget such as 2048 fits. In the Anthropic C# SDK, those older models take the number through `BudgetTokens` on `ThinkingConfigEnabled`, assigned within `MessageCreateParams`:

```csharp
MaxTokens = 8000,
Thinking = new ThinkingConfigEnabled { BudgetTokens = 2048 },
```